**I allowed `*.example.com`, so why is `example.com` blocked?**

*This is in Claude Desktop on third-party (3P). I assumed the wildcard covered the bare domain.*

It doesn't. In `allowedEgressHosts`, the egress allowlist, a wildcard matches one or more leading subdomain labels. `*.example.com` matches `a.example.com` and `a.b.example.com`, but not `example.com`, so list the bare domain as its own entry. A list of specific domains looks like this:

```json
["docs.example.com", "*.example.corp"]
```

Be careful with hosts that many organizations share, such as a cloud provider's API endpoint. Once listed, such a host is reachable from the agent's shell with any account's credentials, so a command can send data to an account outside your organization.